A key or secret meant for a self-hosted Claude Managed Agents server can end up at `api.anthropic.com` if the `ant` CLI sends its request there, since all data in the request travels with it. This can happen even to a developer who passed or activated `cma-server`, the `ant` profile created by `cma-server-admin login`. The condition behind it is a terminal that lacks `ANTHROPIC_BASE_URL`, which should hold the URL used at login:

```bash
export ANTHROPIC_BASE_URL=https://cma.example.com
```